A travel-booking company's developer added verbose logging to debug an itinerary agent hosted on company servers. Months later, the log bucket still holds full conversations and tool outputs. The developer had assumed that Anthropic's handling of session data would somehow extend to these copies.

With self-hosted sandboxes in Claude Managed Agents (beta), it does not. Conversation content and tool outputs pass through the worker, the process you run to serve sessions, and they stay in your environment. From the moment session content arrives at the worker, Anthropic's data lifecycle controls no longer cover it. Anthropic cannot enforce retention there, and it cannot see what the worker does with the content after delivery.

The company owns the cleanup. It decides, under its own policies, what to retain, redact or delete, and it builds those rules into its own logging and storage.